**We've got Notion and HubSpot connected already. That should cover a weekly campaign metrics post from Claude Tag, right?**

Those two cover other jobs. Notion is a knowledge and docs connection, used for policy and process answers, and HubSpot is a go-to-market connection, used for reading CRM records. The marketing metrics digest in Claude Tag needs a data warehouse connection, such as BigQuery or Snowflake, because that connection runs the queries behind the digest. Once an admin has added one to the Slack channel, a single message sets up the recurring report:

```text
@Claude every Monday at 9am Eastern, post last week's campaign metrics as a chart: signups by campaign, week-over-week change, and a two-line note on anything unusual.
```

Name the timezone in the message, since schedules run in UTC.